**Four misreadings of the GitHub MCP setup in Claude Managed Agents (Python SDK)**

An agent in Claude Managed Agents (under `client.beta` in the SDK) needs the GitHub MCP server to create pull requests, because a mounted `github_repository` resource provides only filesystem and git access. These four beliefs about the setup are wrong.

**"The server declaration is where the login goes."** The declaration contains no credentials. It states a type, a name and an address:

```python
mcp_servers=[{
    "type": "url",
    "name": "github",
    "url": "https://api.githubcopilot.com/mcp/",
}]
```

**"One entry in `mcp_servers` finishes the job."** The server also gets an entry in the agent's `tools` list. That entry points back to the server by the `name` chosen in the declaration:

```python
{"type": "mcp_toolset", "mcp_server_name": "github"}
```

**"My `GITHUB_TOKEN` covers the MCP server too."** The repository's `authorization_token`, for example `os.environ["GITHUB_TOKEN"]`, is for git access to that repository. MCP authentication uses a separate OAuth credential stored in a vault, and the session names the vault through `vault_ids=[vault_id]`.

**"The built-in toolset is all on or all off."** The `agent_toolset_20260401` entry has two levels. `default_config` applies across the toolset, and `configs` adjusts single tools by name:

```python
{
    "type": "agent_toolset_20260401",
    "default_config": {"enabled": True, "permission_policy": {"type": "auto"}},
    "configs": [
        {"name": "web_fetch", "enabled": False},
        {"name": "web_search", "enabled": False},
    ],
}
```

With this entry the toolset is enabled under the `auto` permission policy, while the two web access tools, `web_fetch` and `web_search`, are switched off.